**Controls to recheck after delivering a managed MCP server as a Claude Desktop plugin**

Two controls change when an administrator moves an MCP server out of `managedMcpServers` and into a marketplace plugin in Claude Desktop. First, tool permissions have to be set again for the plugin server, because the managed server's `toolPolicy` stays behind. Second, users keep a way to switch the plugin off through their own Claude Code settings. Only turning it off in the app is blocked, and that block comes from setting `installationPreference` to `"required"`.